A funeral-flowers delivery company is handling a suspected break-in, and its checklist keeps branching on a banner or label that the administrator can't find. Her screen offers a single credential under a different heading.

This is how an MCP tunnel's page looks in Claude Enterprise when the organization doesn't have access to MCP tunnels: a **Tunnel token** appears in place of a banner or a **Beta token**. The compromise response still has a path for her, selected by what the page lets her do with that token.

| What is possible with the **Tunnel token** | Steps to follow |
|---|---|
| Its value can be shown | The steps for "This is a beta tunnel" |
| It can only be rotated | The steps for a **Beta token** |

She finds that rotating is her only option, so she follows the **Beta token** steps.